**An author submitted four test prompts with a new Agent Skill, and all four are things the Skill is meant to handle. Accept it?**

The count is fine but the coverage isn't, so send it back. Enterprises should require an evaluation suite of 3–5 representative queries for each Agent Skill, and four is within that range. The suite has to span three kinds of cases, though: queries where the Skill should trigger (activate), queries where it should not trigger, and ambiguous edge cases. This submission contains only the first kind, so it says nothing about whether the Skill stays inactive on unrelated requests. Ask the author to swap in or add at least one should-not-trigger query and one ambiguous one.